The compromised MCP tunnel response is the fallback in Claude Enterprise when an Owner's attempt to revoke a leaked token fails twice. When the revoke goes through, the leak response carries on to the check of certificates and tokens. A revoked connect token may still have open connections at that point, and the Owner and engineer should not hold off until those connections end.